A ticket lands in Aaliyah's queue with four screenshots of a redesigned invoice page attached. She is the engineer on it, and she spends the morning zooming in to guess which of the product's components each box is meant to be.

The screenshots came from a prototype made in Claude Design, and Claude Code can open such a prototype directly. Aaliyah can then build from the actual artboards (the individual screens) and the components in them rather than from flat pictures.

The route depends on where the design was made. If it was designed in a Claude Code session, that same session can be asked to build it. If it was designed somewhere else, Aaliyah gets edit access, pastes the design's link into Claude Code inside the repository, and asks Claude to implement it.